**Two routes to an extra JSON body field in the Anthropic Go SDK**

*A teammate told me `option.WithJSONSet()` is the one and only way to get an extra field into a Claude API request body from Go. I build my params in one function and make the call in another, so I'd rather keep the field with the params. Am I stuck?*

You aren't stuck, because your teammate named only one of two routes. The Anthropic Go SDK lets you add an undocumented field to a JSON body either with the `option.WithJSONSet()` request option or by calling `SetExtraFields` on the params struct itself. The params struct is the typed value that describes the request, such as `anthropic.MessageNewParams`. Since you want the field to be set where the params are built, `SetExtraFields` matches your layout.